With a long list of shortfalls against a new regulation and limited staff, a privacy program manager has to decide what gets done first.

The reg-gap-analysis skill in Anthropic's privacy-legal plugin (claude-for-legal repository) starts from the point that not every gap is equal, and has Claude sort gaps by three criteria. The first is a hard deadline with teeth, which means an effective date plus active enforcement plus real penalties. The second is the effort-to-impact ratio: a policy language update is cheap, while a product rebuild is not. The third is what the company has already half-done. The skill's example is that if a company is 80% there for GDPR, the state law delta may be small.

The sorted gaps then feed the skill's remediation plan, which separates must-do items before enforcement from lower-risk should-do items.